**A conversation about retrying Claude Tag Bundle attachments**

Two engineers at a Claude Enterprise organization are pairing on a Python script that uses the Claude Tag API (beta) to attach Bundles to Slack channels.

**Priya:** The connection dropped during an attach. If I run it again, do I end up with two attachments?

**Tomás:** No. A Bundle can be attached to a given channel or workspace only once. The second call gives you `200` and the Bundle target that's already there.

**Priya:** Bundle target?

**Tomás:** The record of one Bundle attached to one channel or workspace. Its type is `beta_claude_tag_bundle_target`, under `beta/organization/claude_tag/bundles/targets`.

**Priya:** So detach is equally forgiving?

**Tomás:** It reports differently. Detach twice and the repeat comes back `404`, so your retry loop has to expect that.

**Priya:** Can I look the target up with the Slack channel ID?

**Tomás:** The target ID is opaque and is never the channel's or workspace's ID. It is stable, though. Detach and reattach the same pair and you get the same ID. You also have to pass the Bundle ID, because the target doesn't carry it:

```python
client = anthropic.Anthropic()

target = client.beta.organization.claude_tag.bundles.targets.retrieve(
    "btgt_011CZkZpBv9yQd6wKhAr8MnU1CZkZwPd5fSj8tMxUr3ZcH",
    bundle_id="capp_011CZkZjLP1cWxj5EtMmdgbq",
)

print(target.type)
```

**Priya:** One channel on my list returns `400` every time I attach.

**Tomás:** Check whether an on-call setup manages it. Attach and detach both return `400` for a channel or workspace under an on-call setup. They do the same for the on-call Bundle, wherever you point it. Take those out of the retry loop.